**Q: I used to have to decide whether something was a quick chat or a Cowork job before I even typed anything. My company just got the "unified" Claude. Which one do I pick now?**

You don't pick. The new unified Claude experience, available on Enterprise plans, brings chat and Cowork together on web, desktop, and mobile. Every conversation starts as a chat. When your task needs to run code or work with files, Claude continues that same conversation in an isolated cloud sandbox managed by Anthropic, called a Cowork cloud session. Claude doesn't ask you to switch modes when that happens. Once the work is finished, Claude returns it to you for review.